A developer designing storage for a recipe search app needs to know what comes back when she sends a couple of texts to be turned into numbers, and how long each result is.

The Python example in the Claude Cookbooks embeddings guide shows this with Voyage AI's `voyageai` package and the `voyage-2` model:

```python
import voyageai

vo = voyageai.Client()

texts = ["Sample text 1", "Sample text 2"]

result = vo.embed(texts, model="voyage-2", input_type="document")
print(result.embeddings[0])
print(result.embeddings[1])
```

Here `result.embeddings` is a list of two embedding vectors, one per input string, and each vector contains 1024 floating-point numbers. The guide shows the printed output beginning `[0.02012746, 0.01957859, ...]` for "Sample text 1" and `[0.01429677, 0.03077182, ...]` for "Sample text 2". With `voyage-2`, she should plan to store 1024 numbers for each recipe text she embeds.